Hints for an escape-room venue come from a Java service that calls Claude. Its developer has learned two tricks in the Anthropic Java SDK: passing a `JsonValue` (raw JSON) to a builder method to send an unsupported value, and passing `JsonMissing.of()` to leave out a required parameter. He tries both on the model name and on the token limit, and all four attempts end in exceptions.

On a Messages request, `model` and `maxTokens` accept neither trick. The SDK reads these two parameters before it sends the request, so a `JsonValue` override makes `create()` and `createStreaming()` throw an `AnthropicInvalidDataException`. Omitting either one also makes both methods throw an exception. The working version sets ordinary values:

```java
MessageCreateParams params = MessageCreateParams.builder()
    .model(Model.CLAUDE_OPUS_5_6)
    .maxTokens(1024L)
    .addUserMessage("Give a gentle hint for the clock puzzle")
    .build();
```

For a model without a constant, `Model` offers `of()`.